The meeting of deep domain knowledge and AI-native tooling was the topic of one Builder stage talk at Code with Claude. That talk came from a University of Queensland speaker, Jason Tangen, and it was listed for 10:00 – 10:30, following the community general session with Anthropic's Boris Cherny. Tangen's session carried the title "What happens when domain experts can finally build".